An incident investigation agent fetches server logs through tool calls for hours, and old log output is removed from the conversation as it goes. On Claude Opus 5.5 the agent received notice before each removal, and the developer's design counted on it noting key error lines at that moment. On Claude Opus 5.6, findings from early logs are sometimes gone by the final report.

The removal comes from context editing, a beta feature that can clear old tool results from a conversation. Claude Opus 5.5 gets a warning first. Claude Opus 5.6 doesn't, so any saving step that depends on the warning has nothing to trigger it.

The developer should check that the agent saves the results it needs in time on Claude Opus 5.6. One design has the agent record important log lines soon after each result arrives, before context editing can clear it.